**Which command encrypts leftover plaintext secrets on Docker Compose?**

*Self-hosted Claude Managed Agents, mid-rollback, log says `no encryption key is configured`.*

Use the server binary's `reseal` command, run from the new release's Compose directory. Beforehand, copy the `CMA_STORE__CREDENTIALS_ENCRYPTION_KEY` line from the new `.env` to the old one and run `docker compose down` in the old directory. Then run:

```bash
docker compose up --build -d cma-server
docker compose exec cma-server sh -ec '
  case "$(uname -m)" in x86_64) plat=linux_amd64 ;; aarch64) plat=linux_arm64 ;; esac
  exec "/opt/cma-server/bin/$plat/cma-server" reseal -config /etc/cma-server/config.yaml'
```

The first command starts `cma-server`. The second picks the `linux_amd64` or `linux_arm64` binary according to `uname -m` and runs `reseal` with `/etc/cma-server/config.yaml`. Once that's done, redeploy the old release.